**I swapped my executor to Claude Fable 5.2 and the advisor tool now returns a 400. My advisor is still Claude Opus 5.5. Is that the problem?**

Yes. The advisor tool, which is in beta, pairs the executor (the model running your request) with a second model that advises it, and the allowed pairs depend on the executor. A Claude Opus 5.5 executor accepts several advisors, Claude Opus 5.5 and Claude Fable 5.1 among them. A Claude Fable 5.2 executor accepts exactly two: Claude Fable 5.2 and Claude Mythos 5.2. Every other advisor gets a 400 error. Change the advisor's `model` to `claude-fable-5-2` or `claude-mythos-5-2` in the same edit that changes the executor's model ID.